Enterprise search in Claude can use the Microsoft 365 connector as one of its sources. Once enterprise search is enabled, it can query Microsoft 365 alongside the organization's other connected services, giving unified search across Slack, Google Workspace, Microsoft 365, and more. The Microsoft 365 connector itself searches across SharePoint, OneDrive, Outlook, and Teams, within what each member can already see.